**What a 5xx means for the earlier connection during a change of scopes (Linked billing, beta)**

A 5xx response from the code exchange leaves the customer's link uncertain when the exchange was for a change of scopes. In Claude Platform's Linked billing beta, such an exchange ends the earlier connection between the customer's Claude organization and your user profile and then makes a new one. After a 5xx failure, the earlier connection might be gone already. Claude API requests that you bill to the customer are refused until a new exchange succeeds.